**Q: I heard Claude in Slack got smarter about when to chime in. What does it actually look at now?**

You're thinking of the Claude Tag update that Anthropic announced on August 13, 2026, in an article titled "Claude Tag now reads even more of the room." Claude Tag is the product that puts Claude in a Slack channel with your team. Since that update, Claude draws on three things when deciding whether to contribute: context from across the channel, its memory, and the standing instructions users have given it. It looks at all messages in the channel to understand the full context, which Anthropic says lets it determine more accurately whether it should join a conversation unprompted.